A freelance developer named Tomás is building a report for a publishing client. For every outside tool server that the client's agents use, the report should show the default permission setting, and he needs to know which options can appear and whether they carry extra details to print.

In the Anthropic Terraform provider, which is in public beta, the `anthropic_beta_agents` data source describes this at `items.tools.mcp_toolset.default_config.permission_policy`. The parent `default_config` is the resolved default configuration for all tools from an MCP server, and `permission_policy` is its policy for tool execution.

Three nested attributes sit under that policy: `always_allow`, `always_ask` and `auto`. All three are read-only. The schema lists no fields inside any of them, so Tomás has no documented sub-values to extract. His report needs to handle those three names and needs no columns for further settings beneath them.